**What exactly is the "grant" in "workload authorization grant"? Is it the thing that gets sent to the MCP server?**

The grant is a short-lived JSON Web Token (JWT) that identifies the agent and your organization. Anthropic signs one when a Claude Managed Agents session calls the MCP server.

The grant goes to the MCP server's authorization server, which returns an access token in exchange. Anthropic then calls the MCP server with that access token. So two tokens are involved: the signed grant, which says who is asking, and the access token, which is used on the MCP call.

You set up the `wag` credential in a vault once, and Anthropic obtains an access token whenever an agent needs one. The feature is in beta and available by request.